**The name and description at the top of SKILL.md**

The top of SKILL.md, the instruction file in every Claude skill, carries the skill's name and a statement of what the skill does. Claude scans this information first. It uses that scan to decide whether or not to load and use the full skill during a conversation. The instructions for doing the task come below these opening details.